# Security review memo: where trust comes from in a workload authorization grant

**Subject:** our token endpoint for agents in Claude Managed Agents (workload authorization grants, in beta and available by request)

A grant is a JWT that Anthropic sends without a client ID or secret. This memo traces the origin of the values that we rely on.

**Finding 1: the stored issuer comes first.** The customer issuer is the Anthropic URL that identifies the organization running the agents. Our endpoint must match `iss` against the customer issuers that we stored, and only then fetch keys. The sequence is to read `/.well-known/openid-configuration` under the issuer URL, check that the `issuer` in that document is the same URL, and retrieve the keys from `jwks_uri`.

**Finding 2: three claims share one ID.** In `https://identity.anthropic.com/issuers/iss_abcdefghijklmnopqrstuv`, the final ID is opaque. The `tenant` claim holds that same ID. The `sub` claim combines `tenant` with `agent_id`, as in `wimse://identity.anthropic.com/issuers/iss_abcdefghijklmnopqrstuv/agent/agent_011CYm1BLqPXpQRk5khsSXrs`.

**Finding 3: the audience originates with us.** `aud` is a one-item array containing our server's issuer URL, character for character as our metadata publishes it. This is a different URL from the customer issuer in `iss`.

**Finding 4: authorship is split three ways.**

- Our metadata determines `aud`.
- The customer determines `nickname`, `scope` and `aud_tenant`.
- Anthropic determines the rest: `iss`, `sub`, `iat`, `nbf`, `exp`, `jti`, `tenant`, `workspace`, `agent_id` and `platform`.

**Action:** identify agents by `iss` plus `sub`, keep `nickname` out of authorization decisions, and confirm that any `aud_tenant` account belongs to the customer named by `iss`.